Claude Enterprise in-app surveys, which ask team members how Claude is helping, have two stated conditions tied to an organization's setup. They can now be enabled for organizations that use customer-managed encryption keys. They are not currently available with a HIPAA configuration. Both points were stated when the feature became generally available for Claude Enterprise.